**Order of operations, please: a connect token for our Claude Enterprise MCP tunnel leaked, and the tunnel's page shows our certificate authority was revoked. Which do we repair first?**

New connect tokens come first. The Owner has them deployed, then asks the engineer who runs the tunnel stack to follow the procedure for a revoked certificate authority (CA), titled "If the CA was revoked." Calls fail until the CA is replaced. Had the leaked credential been a setup token, there would be no connect tokens to deploy, and the engineer would go directly to that procedure.

This path assumes the check found no unknown certificate or token, meaning one that no cluster or host uses and no Owner recognizes. That case takes precedence and leads to the compromised MCP tunnel procedure.